**Q: Which Redis commands does the Claude Agent SDK for Python's `RedisSessionStore` issue on write and read?**

A write, `append()`, is an `RPUSH` onto the transcript list together with an index update, both sent in a single `MULTI`. A read, `load()`, is `LRANGE 0 -1`, which fetches the whole list.

`RedisSessionStore` is a reference implementation of `SessionStore`, the protocol through which the SDK mirrors session transcripts, and it isn't maintained as production code. Its lists are unbounded, so a subclass can add a TTL with `EXPIRE` if you need one. Set `maxmemory-policy noeviction` or use a dedicated DB, since eviction silently drops session data. A failed `append()` is logged and emits a `MirrorErrorMessage` without blocking the conversation, so monitor for those messages.